`output_config` has two fields that a Claude API prompt cache pre-warm treats in opposite ways. A pre-warm is a `max_tokens: 0` request that writes the cache without generating output. Setting `output_config.format` on it causes an `invalid_request_error`. The `output_config.effort` field is accepted and should equal the effort value of the real traffic. This Python SDK example warms the cache for traffic that runs at high effort, with `SYSTEM_PROMPT` as the shared prompt:

```python
client.messages.create(
    model="claude-opus-5-6",
    max_tokens=0,
    output_config={"effort": "high"},
    system=[{
        "type": "text",
        "text": SYSTEM_PROMPT,
        "cache_control": {"type": "ephemeral"},
    }],
    messages=[{"role": "user", "content": "warmup"}],
)
```